Prompt caching and model selection are two ways to use fewer of the monthly Claude API credits included with a Claude Max, Ultra, or Team plan. Prompt caching is meant for context that repeats across requests. Model selection means choosing a model that fits each task. The choice of model matters because monthly cost depends mainly on two things: the model used and how often the application runs.